A genealogist experimenting with automatic name-finding wants a rough yardstick. She has no sense of what a normal score looks like for spotting people, places and organizations in text, and she noticed that two runs gave her slightly different figures.

The knowledge graph evaluation in Anthropic's claude-cookbooks repository publishes a baseline for entity extraction. Recorded with `claude-haiku-4-5` and the guide's extraction prompt, precision was 0.80–0.90, recall was 0.70–0.85, and F1 was 0.75–0.85. An entity counts as correct when its canonicalized name matches a hand-labeled entity in the same document.

The README calls these ranges indicative, because actual scores vary run to run due to model non-determinism, which fits the differences she saw. The figures belong to `claude-haiku-4-5`. The script now defaults to `claude-haiku-5-5` and has to be re-run to refresh them.